Claude Fable 5.2 and Claude Mythos 5.2 handle computer use through the `computer_toolset_20260801` toolset. Their predecessor, Claude Fable 5.1, takes computer use in two forms: that same toolset, or the earlier `computer_20251124` tool when the request carries the `computer-use-2025-11-24` beta header. The 5.2 models narrow this choice. Declaring a `computer_20251124` tool in a request to either of them returns a 400 `invalid_request_error`. Amazon Bedrock is the one platform where the earlier tool is still accepted.